Twelve tools, split eight and four, make up the tool list of one payments plugin in the Claude marketplace on claude.com. The two prefixes that mark the groups are:

```
developer-documentation___
payment-actions___
```

The first prefix covers the larger group of eight tools, and the second covers the remaining four. This tool list belongs to the Checkout.com plugin, described on its page as the Checkout.com MCP.